**Q: Our Claude Enterprise settings have something called "Shortened session length." What's the actual security benefit? It just sounds annoying.**

The benefit is that it limits how long a compromised Claude session could stay valid. Without the setting, a session remains active as long as the user stays active, with no fixed end date. Shortened session length adds a hard maximum for all users in the organization, after which a fresh sign-in is required regardless of activity. If a session is compromised, it can only last until that maximum is reached. The cost is the inconvenience you noticed: users must sign in again at the interval you choose. The control exists for Enterprise organizations and for Console accounts.